A few seconds can pass between a Claude Managed Agents session (beta) going idle and its output files showing up. A program that asked the agent for a report and looks immediately might not find it yet, and it should retry. In the Anthropic Go SDK, the call to repeat is the session-scoped `client.Beta.Files.ListAutoPaging`; the attempt count and pause below are example values.

```go
found := false
for attempt := 0; attempt < 5 && !found; attempt++ {
    files := client.Beta.Files.ListAutoPaging(ctx, anthropic.BetaFileListParams{
        ScopeID: anthropic.String(session.ID),
        Betas:   []anthropic.AnthropicBeta{anthropic.AnthropicBetaManagedAgents2026_04_01},
    })
    for files.Next() {
        if files.Current().Filename == "report.csv" {
            found = true
        }
    }
    if err := files.Err(); err != nil {
        panic(err)
    }
    if !found {
        time.Sleep(2 * time.Second)
    }
}
```